A platform administrator maintains a setup script that installs the same tool servers on every new developer machine with Claude Code. On some older machines the script reported success, yet a few people later found a server missing, and the administrator wants to know whether that success message could be trusted.

The Claude Code version explains the gap. Before v2.1.283, `claude mcp add`, `claude mcp add-json`, and `claude mcp remove` reported success even when the change to `~/.claude.json` couldn't be confirmed. From v2.1.283 on, when Claude Code cannot read that file back for an MCP (Model Context Protocol) server in the `user` or `local` scope, it says the server "may not have been saved" or "may not have been removed" and gives the reason in parentheses. To verify an entry, the administrator runs `claude mcp get <name>`, from the project directory for a `local`-scope server, and repeats the command if needed.